**Can Claude Cowork write postmortem drafts automatically so nobody has to remember to kick it off?**

Yes, with a scheduled task. Create one by asking Claude to set it up or by opening Scheduled in the sidebar. The aim is for the first draft to exist before the review meeting is scheduled. For example:

```
Set up a scheduled task for every weekday at 6pm: check PagerDuty for incidents resolved in the last 24 hours, run /incident-response on each one, and write the draft to Incidents/<incident-id>/incident-response-draft.md.
```

That task finds recently resolved incidents in PagerDuty, runs `/incident-response` (the Engineering plugin's incident skill, with your customizations) against the channel and timeline, and writes the draft into the matching incident folder.